The plant care app a small nursery built on the Claude API passed its early tests. Then a customer pasted in a seed packet that said to sow in spring, and the reply advised autumn sowing, stated with full confidence. The developer suspects a broken integration.

This symptom matches a behavior called hallucination: a language model generates text that is factually incorrect or inconsistent with the context it was given. Advice that contradicts the pasted seed packet is the second kind. Even the most advanced language models, Claude included, can sometimes do this, and it can undermine the reliability of an AI-driven product.

Anthropic's techniques for reducing it include letting Claude say "I don't know," grounding answers in direct quotes, and verifying claims with citations. They reduce hallucinations significantly without removing them entirely, so the nursery should still validate critical information.